**`peer-video-state-change` (Zoom Video SDK for Web)**

`peer-video-state-change` is the event that the Zoom Video SDK for Web fires when another participant's video state changes. Its payload carries `action` and `userId`. An `action` of `'Start'` means the participant turned video on, so the app attaches it at 360p and appends the returned element to a container. A value of `'Stop'` means video went off, and the app detaches it. In the code, `stream` is the media stream from `client.getMediaStream()`.

```javascript
client.on('peer-video-state-change', async (payload) => {
  const { action, userId } = payload;

  if (action === 'Start') {
    const element = await stream.attachVideo(userId, VideoQuality.Video_360P);
    container.appendChild(element);
  } else if (action === 'Stop') {
    await stream.detachVideo(userId);
  }
});
```